**My saved transparency log checkpoint was signed by a key that's about to be replaced. Do I need to throw it away and start over with a fresh baseline?**

No, keep it. A checkpoint is the signed note that commits to every entry in your Access Transparency log so far, and the one you stored still verifies after a planned key rotation. Earlier keys are not dropped from the `log_keys` array that `GET /v1/compliance/transparency_log/keys` returns, so the key that signed your old checkpoint can still be found there by its `key_hash`. The replacement key takes over new checkpoints from the cutover onward. Your saved checkpoint is also what lets you show that the log has stayed consistent since you began watching it. The transparency log is a beta part of the Compliance API.